**Briefing: Anthropic's webinar "How Anthropic secures its agents"**

*Date and speakers.* Anthropic scheduled this one-hour webinar for January 20, 2027, from 11:00 AM to 12:00 PM PT. The two speakers named for it were John Lopus and Liam Plambeck.

*The problem it addresses.* The webinar page says that giving an AI agent real access means planning for three things: overreach, hijacking and misuse. Those three risks set the agenda for the hour.

*Where the examples come from.* The session was to show how Anthropic secures agents in two settings. One is its products. The other is its own engineering, where, by Anthropic's account on the webinar page, Claude writes most of the code that the company merges.

*The structure of the defense.* Anthropic says it stacks three layers, and the speakers were to walk through each of them:

1. the model and its safeguards,
2. the controls that the user runs ("the controls you run," in the page's words), and
3. monitoring.

*What attendees were to take away.* After covering Anthropic's own practice, the webinar was to turn that material into concrete steps that attendees can apply to their own agents.